`1d` is the `time_bucket_width` value that produces separate rows for each day in a Usage and Cost Analytics API report by project or project tag (beta, Claude Enterprise). This Python request returns daily rows for November 2026:

```python
import anthropic

client = anthropic.Anthropic()

rows = client.beta.organization.analytics.cost.list(
    starting_at="2026-11-01T00:00:00Z",
    ending_at="2026-12-01T00:00:00Z",
    group_by=["claude_project_id", "tags.claude_project[cost_code]"],
    time_bucket_width="1d",
    limit=1000,
)
```

Java and PHP name the parameter `timeBucketWidth`, and C# and Go name it `TimeBucketWidth`. The range can still cover up to 31 days.